The health checklist is the standard that every eval of a Claude-powered app must satisfy. An eval here means input examples, a way to run the app on each one, and a way to grade each output. The checklist examines task design, harness design, metrics hygiene, grader design, and the eval's ability to detect the change being measured. During construction, its items are requirements that the runner, grader and case set meet by default. Applied to an eval that already exists, it works as verification. It also runs once more on the finished build, ahead of the first full paid pass.